`ID` is a field on the metadata that `client.Files.Upload` returns in the Anthropic Go SDK (1.65.0 or later, no beta header). Its value is the `file_id` of the uploaded file in the Claude Files API, and subsequent message requests use that value to reference the file. If the result is stored in `meta`, the identifier is `meta.ID`.

```go
// f is an open file
meta, err := client.Files.Upload(ctx, anthropic.FileUploadParams{
    File: anthropic.File(f, "upload_me.txt", "text/plain"),
})
// meta.ID is the file_id
```